Who decides depends on the kind of question in the Model Context Protocol's Core Primitives Working Group (WG). Admitting a new member goes through WG Member sponsors. An in-scope technical design needs the consensus of the group. Scheduling meetings, ranking proposals, and triaging or closing an in-scope SEP need no such consensus, though SEP decisions must have a documented rationale. Those autonomous calls belong to the WG Leads.